Claude Fable 5.2 (`claude-fable-5-2`) is classed as a Covered Model, and 30-day data retention is required to use it. An organization on zero data retention (ZDR) receives `400 invalid_request_error` when calling it. A second organization-level limit affects one feature: structured outputs are not available on Claude Fable 5.2 in a CMEK (customer-managed encryption key) organization.